A technical artist joins a small studio that has put live video meetings inside its game-engine project. On her first day she opens the project and cannot tell which parts belong to the studio and which belong to Zoom.

The partner-built Zoom plugin for Claude, kept in the anthropics/knowledge-work-plugins GitHub repository, gives her a map. The Unreal architecture page of its Meeting SDK skill describes a Zoom Meeting SDK integration in Unreal as four layers. The first is the Unreal game/app layer, made of C++ and Blueprint graphs. The second is the Unreal wrapper layer, which handles method adaptation for Blueprint and C++. Third comes the core Meeting SDK layer, the native behavior baseline. The fourth is a backend signature/token service. With these four names she can place the studio's Blueprint graphs in the game/app layer and see that signatures and tokens belong to a backend service.